OpenAI SDK compatibility, one of the endpoints for calling Claude, returns a 400 error when the thinking type is `"adaptive"`. On `messages/create` in the Claude API, that value turns on adaptive thinking, where Claude determines whether and how much to think:

```json
{"thinking": {"type": "adaptive"}}
```

The compatibility endpoint refuses this type, so a developer can't use it there to request adaptive thinking. Anthropic's OpenAI SDK compatibility page lists the values that do work.